A chess-coaching site has an admin slider that sets how many tokens the model may spend reasoning before it explains a position. While porting the site to Claude Fable 5.2, the developer looks for the place to plug in that number.

The slider reflects extended thinking, the manual `budget_tokens` mode found on earlier models. Claude Fable 5.2 works differently: it uses adaptive thinking, in which the model itself decides how much to think. Adaptive thinking is always on for this model and can't be turned off.

The control that remains is the effort parameter, which steers how deeply Claude Fable 5.2 thinks. Its default on the Claude API is `high`. The developer should drop the token-count slider and the `budget_tokens` value behind it, and let the admin page choose an effort level for each coaching feature.